Echo in a Zoom Meeting SDK meeting may result from having no echo cancellation, and headphones are the recommended answer. Hearing nothing at all may mean audio was never connected, which joining audio resolves. A user who is muted calls for a look at the mute state. The Meeting SDK troubleshooting guide in the partner-built Zoom plugin for Claude collects these three cases in its "No Audio" table.